`client.files.list()` enumerates the files held in the Claude Files API. In the Anthropic TypeScript SDK (0.119.0 or later, no beta header), the call is consumed by asynchronous iteration: a `for await` loop receives one file object per pass. The loop below prints the ID, name and byte size of each file.

```typescript
for await (const f of client.files.list()) {
  console.log(`${f.id}: ${f.filename} (${f.size_bytes} bytes)`);
}
```